**Keeping intermediate tool results out of Claude's context**

Some Claude API workflows chain several tool calls where only the final, filtered output is useful. Passing each intermediate result through the context spends input tokens on data that does not matter to the answer. Having code execute the chain and hand back just the filtered outcome avoids that expense, and the feature that works this way is programmatic tool calling. On agentic search benchmarks, its documentation reports that input tokens fell by 24% while the score rose.